**Before I write my own helpers for Claude Managed Agents, which basics are already covered? I was about to build file search and a find-and-replace tool.**

Both exist already. The prebuilt toolset `agent_toolset_20260401` has eight tools in four areas:

- Shell: `bash` executes commands in a shell session.
- Local files: `read` opens a file, `write` writes one, and `edit` performs string replacement in a file.
- Local search: `glob` does fast file pattern matching, and `grep` searches text with regex patterns.
- Web: `web_fetch` gets content from a URL, and `web_search` searches the web.

Your find-and-replace helper maps to `edit`, and file search maps to `glob` or `grep`. In a `self_hosted` environment, though, your worker must supply and run the file and bash tools itself.